Leila maintains software for a property management firm. Tenants upload photos and lease documents, staff want answers that point back to the passage they came from, and her app sends the same long instructions with every call. She wants one place to study what Claude offers for all this.

"Features of Claude", a module of the Claude Academy course "Building with the Claude API", gathers these topics. "Image support" and "PDF support" match the uploads, and "Citations" matches the request for traceable answers. Three lessons deal with prompt caching, the subject to study for her repeated instructions: "Prompt caching", "Rules of prompt caching" and "Prompt caching in action".

The module also opens with "Extended thinking" and has "Code execution and the Files API" as its last lesson. "Quiz on features of Claude" follows.